Should an MCP server advertise scopes per tool or per resource, and if so, how? How should a client ask for such scopes and display them? And what can express permissions more finely than scope strings, as with Rich Authorization Requests, structured denials, and remediation hints? These questions are discussed in the Model Context Protocol's Authorization Interest Group, under the heading of scope and permission granularity.